A contract developer building a Windows kiosk for a university lecture hall wants one part of her program to receive typed captions and another to receive automatic speech-to-text, without mixing that logic into the event-handling class.

The Windows Meeting SDK captions example in the Zoom plugin (`partner-built/zoom-plugin` in the anthropics/knowledge-work-plugins repository) separates the two. Its C++ class `ClosedCaptionControllerEventListener` takes two callbacks, `onTranscription` and `onCaption`, and keeps them in the members `m_onTranscription` and `m_onCaption`. Both are optional because the header defaults them to `nullptr`, so she can supply either, both or neither. The implementation file declares `using namespace ZOOMSDK;`, which lets SDK types appear without a prefix.

```cpp
using namespace ZOOMSDK;

ClosedCaptionControllerEventListener::ClosedCaptionControllerEventListener(
    TranscriptionCallback onTranscription,
    CaptionCallback onCaption
) : m_onTranscription(onTranscription), m_onCaption(onCaption) {}
```